**Scale factor and baseline resolution in computer use troubleshooting**

The scale factor in a Claude computer use implementation relates the screenshots you return to the real display. Claude's coordinates are in screenshot pixels, so applying them unscaled to a display of another size shifts clicks consistently in one direction. Multiply each coordinate by screen size divided by screenshot size before clicking, and on macOS Retina displays account for the device pixel ratio of 2. Resolution is a separate matter: when accuracy is consistently poor, it is likely too low, and 1280x720 is the baseline to try.